**Q: A Slack channel has a Claude Tag record, but my script never registered it. I thought channels only got records through the API. How did it get there?**

The API is just one of three routes. A channel is set up in Claude Tag, which means that it gets a settings record, when any of these happens:

1. A person sets it up in claude.ai.
2. Claude is first used in the channel. Usually that occurs when a person adds Claude to the channel in Slack.
3. You call Set Up Slack Channel in the Claude Tag API (beta, Claude Enterprise organizations only).

Either of the first two routes explains a record that your script didn't create. When you do use the third, the request requires Slack's own workspace ID and channel ID.